**`content` on a refused Claude API response**

`content` on a Claude Messages API response with `stop_reason: "refusal"` depends on when the refusal arrived. If it came before any output, `content` is empty and there is nothing to keep:

```json
{"content": [], "stop_reason": "refusal"}
```

If it came partway through, `content` holds the blocks produced before the refusal. Those blocks are incomplete, so the application should discard them. In both cases the refused request counts against rate limits.